Leila built an internal tool that answers Claude Code's permission prompts through `--permission-prompt-tool`. Looking at exported logs, she wants to find the calls that were turned down at a prompt, whether by a person or by her tool.

In Claude Code's OpenTelemetry event `claude_code.safety_event`, the `category` value `"user_rejected"` marks them. It means someone declined or dismissed a prompt that had no category (no `category` value names its check) or that only a hook required. It also applies when a `canUseTool` callback or a `--permission-prompt-tool` tool denied such a prompt. The detail attribute is `decision_source`, which says who or what decided, using a `tool_decision` `source` value or `"other"`.

The event comes only from v2.1.307 through v2.1.311, and sessions that fetch feature flags drop it at their next refresh. On v2.1.312 and later it isn't sent, so Leila queries `tool_decision` events.